Charges meant for a customer can land on the app operator's own bill in Linked billing, a beta feature of Claude Platform OAuth. The cause is a request sent with the operator's API key instead of the customer's OAuth access token, lacking the full guard. Two forms of request end this way: one with only the `anthropic-user-profile-id` header, and one with neither that header nor the billing setting. The piece missing in both is `billing_policy` with `bill_to: "user_profile"`.